A DevOps engineer opens a pull request that adds a risk question and edits the approval policy. Claude's comment warns that "rules still hold on these files", and he stops, assuming he broke something.

He is adding a custom classifier to Claude Approvals, which is in public beta on Team and Enterprise plans. A custom classifier is a question about a pull request that a Claude model answers. Its definition, `def.yml`, and the edit to `.claude/approvals.yml` that names it go together in one pull request, and Claude comments on that pull request.

The warning is expected when the edited rule is enforced, and it doesn't block the merge. The part of the comment to check is **Policy files in this change**. He merges the pull request once that part reports no refusal.